**Q: Is the advisor in Claude Code going away?**

It is turning off in most places. Anthropic published a Claude changelog entry on December 21, 2026, labeled "Deprecated", announcing that the experimental advisor feature in Claude Code would turn off starting January 5, 2027. The advisor is a feature that brings a second model's input into a task. The change applies when Claude Code is used through Anthropic's own API and apps, with one exception: Claude Enterprise in AWS Marketplace. The same entry said that, for now, users can turn the advisor back on with an environment variable.